**Late results and the prompt cache**

A late result, in async tools on the Claude Messages API, is a `tool_result` sent after a call was first answered as `"running"`. It is appended at the end of `messages`, so prompt caching usually keeps working undisturbed. There are two exceptions. Following an empty response or one you leave out, a late result can invalidate the cache from the previous result on. Directly after a response that ends at a `compaction` block, it can invalidate the cache from the call's latest result before that block on. Separately, adding the wait tool alters `tools`, and that invalidates the cache.